**I wrote an SSE parser for Claude streaming. Can I point it at Bedrock's `bedrock-runtime` endpoint and expect plain SSE?**

Don't expect that. Amazon Bedrock's `bedrock-runtime` endpoint supports Messages API streaming for all Claude models, but it does not stream plain server-sent events (SSE). Streaming itself is available there, and the difference is in the format.

On the Claude API, setting `"stream": true` when creating a Message streams the response as SSE, which is what your parser was presumably built for. The caveat is attached specifically to `bedrock-runtime`, which is a separate platform option from Amazon Bedrock for streaming availability.